To cut repeated input processing, a developer at a bicycle-rental chain marks every tool result in his fleet-updating agent as cacheable, and soon has more markers than a request allows.

Prompt caching on the Claude API permits four `cache_control` breakpoints. In a loop built on the computer use tool, they are best spent like this:

- One goes after the system prompt and tool definitions.
- Up to three go on the most recent turns, each on that turn's last `tool_result` block.
- The turn breakpoints move forward on every turn.

The last-block placement matters for batch actions, where Claude issues several `tool_use` calls in a single turn. Multiple breakpoints inside one batch act as a single breakpoint, but every one of them counts toward the four. Marking a click, a typing action and a screenshot from the same batch would use three slots for the effect of one.